Running a session in which cloud agents steer local Minecraft bots over MCP takes a leaderboard, a panel for the facilitator, an API for scores, a wiki MCP server and a relay to the bots. All five come from one process, the event server in the `agent-battle/event` directory of Anthropic's anthropics/cwc-workshops repository on GitHub. That server supports a 45-minute hands-on workshop on Claude Managed Agents called Agent Battle, which is published as an unmaintained workshop demo with no affiliation to Microsoft or Mojang.